After a day of site visits, a landscape designer has a long request for Claude and little patience for the keyboard. Some evenings she is at her office computer and other evenings she has only her phone, so she wants to know whether she can speak her words on either one.

She can, with dictation in the Claude apps. According to Anthropic's article of November 20, 2025, dictation is available on both mobile and desktop for users who would rather talk than type. She speaks the request instead of typing it, on whichever device she has. The same article lists voice mode separately, as a feature for natural conversations with Claude on mobile. Of the two, dictation is the one Anthropic described as available on desktop as well.